`support_handoff` is an event that appears in the Zoom Virtual Agent Android samples. According to the Android reference map in the virtual-agent skill of the Zoom plugin, which is partner-built and published in Anthropic's knowledge-work-plugins repository, `support_handoff` events are emitted from JavaScript and consumed in the native layer. JavaScript is the sender and the native Android code is the receiver. The reference map lists this under its observed sample patterns.